**Q: Am I reading this correctly? The training example in the bio-research plugin's sysVI workflow looks like ordinary SCVI, not a SysVI class.**

You are reading it correctly. In the scvi-tools skill of Anthropic's bio-research plugin, the training step uses the standard SCVI class, with `sample` as the within-system batch and `system` (the technology label) as a categorical covariate:

```python
import scvi

scvi.model.SCVI.setup_anndata(
    adata,
    layer="counts",
    batch_key="sample",
    categorical_covariate_keys=["system"]
)
```

A comment in the workflow says that true sysVI (System Variational Inference) would use `scvi.model.SysVI.setup_anndata(...)`, if that is available in your version. It also warns that sysVI may be accessed differently depending on the version and advises checking the scvi-tools documentation for the current API. You can print the installed version from `scvi.__version__`.